Noura Aziz runs a small online ceramics shop and maintains its site herself from the terminal with Claude Code. Her pages rarely appear in search results, and she has no budget for a paid tool. She wants help with search that sits where she already works.

SearchFit SEO is a plugin listed in the Claude plugin marketplace. It is a free, AI-powered toolkit for SEO (search engine optimization, the work of helping pages rank in search). Its listing describes it as bringing professional-grade search optimization directly into Claude Code, and sums up its scope as audit, strategy, optimize, markup, keywords and visibility. For Noura, the two relevant points are that it costs nothing and that it runs inside Claude Code, the tool she already uses for her site.